An SDK client for Claude in Amazon Bedrock needs an AWS region, which is part of the `bedrock-mantle` endpoint URL. Two direct ways supply it: give the region as an argument when constructing the client, or export `AWS_REGION`. Skipping both triggers a fallback in the Python, TypeScript, C#, Go, PHP, Ruby, and Rust SDKs, though not in the Java SDK. The variable those seven SDKs try next is `AWS_DEFAULT_REGION`.